How do you get an agent working again after its session ran into a $25.00 spend cap? Claude Managed Agents (beta `managed-agents-2026-04-01`) calls that pause `budget_reached`, and the work continues once an update to the session's budget is accepted. Choose a figure above the list cost already consumed and post it to the session with cURL.

```bash
curl -X POST https://api.anthropic.com/v1/sessions/$SESSION_ID \
  -H "Content-Type: application/json" \
  -H "x-api-key: $ANTHROPIC_API_KEY" \
  -H "anthropic-version: 2026-10-21" \
  -H "anthropic-beta: managed-agents-2026-04-01" \
  -d '{ "budget": { "type": "limit", "max_list_cost": { "amount": "4000", "currency": "USD" } } }'
```

The string `"4000"` is a count of cents, equal to $40.00.